**`anthropics/anthropic` on the Terraform Registry**

`anthropics/anthropic` is the Anthropic Terraform provider's entry on the Terraform Registry, documented at https://registry.terraform.io/providers/anthropics/anthropic/latest/docs. It has the complete list of the provider's resource types, which is longer than the set that the Claude Platform docs describe. Each resource, such as `anthropic_workspace` or `anthropic_federation_rule`, has a reference page there that gives its arguments and attributes.